**skill-creator analysis.json: six top-level keys, correct?**

Correct. The post-hoc analyzer's output file in the skill-creator plugin (anthropics/claude-plugins-official) has six keys at the top level of its schema. In the order that the sample lists them, they are `comparison_summary`, `winner_strengths`, `loser_weaknesses`, `instruction_following`, `improvement_suggestions` and `transcript_insights`.

Three of the six hold objects: `comparison_summary`, `instruction_following` and `transcript_insights`. The other three hold arrays, with strings in `winner_strengths` and `loser_weaknesses` and objects in `improvement_suggestions`. With the contents emptied out, the outline of `analysis.json` looks like this:

```json
{
  "comparison_summary": {},
  "winner_strengths": [],
  "loser_weaknesses": [],
  "instruction_following": {},
  "improvement_suggestions": [],
  "transcript_insights": {}
}
```